**All I want is one September cost figure per model. Must I fetch daily buckets and add them up myself, as with the legacy Usage and Cost API?**

No. In the beta Usage and Cost Analytics API, leaving out the bucket parameter gives you totals for the whole range. The parameter is now `time_bucket_width`, and it has no default, unlike the legacy `bucket_width`, which defaulted to `1d`. Daily rows appear only when you pass `time_bucket_width=1d`. The usage endpoint keeps the `1m`, `1h` and `1d` widths, and the cost endpoint also accepts `1m` and `1h` buckets along with every filter. This Python SDK call prints one amount in cents per model:

```python
import anthropic

client = anthropic.Anthropic()

rows = client.beta.organization.analytics.cost.list(
    starting_at="2026-09-01T00:00:00Z",
    ending_at="2026-10-01T00:00:00Z",
    group_by=["model"],
)

for row in rows:
    print(f"{row.group.model}: {row.cost.amount}")
```